**Does a Claude Code plugin need every folder?**

An author whose plugin only has to review pull requests can ship a skill and skip hooks, agents and servers. Another who only wants Go diagnostics can ship an LSP server declaration and skip skills and commands. Both choices are valid because Claude Code treats every component type as optional. Skills, commands, agents, hooks, MCP servers and LSP servers are all plugin components, and each is added only when the plugin calls for it.